**Who can open a sharing link that Claude creates in Microsoft 365**

When a Claude Desktop user asks Claude to create a sharing link, the recipients must belong to the same organization and be signed in, or the link won't work for them. Recipients get view access by default, and edit access comes only when the user requests an edit link. If the tenant's or the site's sharing settings forbid the link, Microsoft 365 rejects it. These rules apply to `sharepoint_create_sharing_link`, a tool of the local Microsoft 365 connector in Claude Desktop 19.9903.0 or later.